The `multiagent_20261001` block in Claude Managed Agents (beta) has `subagents` and `workflows` on by default. Setting both to `{"type": "disabled"}` while enabling `advisor` produces an agent that does the work itself yet can consult another model mid-turn. In the Python SDK:

```python
agent = client.beta.agents.create(
    name="Backend engineer",
    model="claude-sonnet-5-6",
    system="You implement backend features end to end.",
    multiagent={
        "type": "multiagent_20261001",
        "advisor": {"type": "enabled", "model": "claude-opus-5-6"},
        "subagents": {"type": "disabled"},
        "workflows": {"type": "disabled"},
    },
)
```

Here `claude-sonnet-5-6` is the working model and `claude-opus-5-6` advises it.